**After moving to a new laptop, do I have to switch on my imported memory and preferences?**

No. When you import an export file from another device into Claude Desktop on third-party (3P) and confirm that the file is your own, Claude uses the imported memory right away, including when scheduled tasks run. App preferences take effect right away too, but only the ones that you haven't already set on the new device.

Paused memory is the exception. It's written into the export file, yet the import skips it. All of this depends on the confirmation: without it, the app imports only the sessions, with the projects and attached files that they use.